A skeptical reviewer at a car-rental company sees a pull request that upgrades a damage-report agent from Claude Opus 4.8 to Claude Fable 5.2 using steps written for Claude Opus 5. She asks why instructions for a different model should be trusted.

They apply because Claude Opus 4.8 and Claude Opus 5 share the traits that those steps address:

- Both accept `thinking: {type: "disabled"}`, forced tool choice and the `computer_20251124` computer use tool.
- Both return text written between tool calls as `text` blocks.
- Both are available under legacy zero data retention (Legacy ZDR) arrangements.

Claude Fable 5.2 differs on each. It returns 400 errors for disabled thinking and forced tool choice, rejects `computer_20251124` outside Amazon Bedrock, puts that narration in `thinking` blocks and requires 30-day retention. Additional Claude Opus 4.8 changes still take precedence where they differ.